**Three conditions for using consumer Claude chats**

Anthropic's consumer data policy for Claude Free, Pro and Max, which includes Claude Code used from accounts on those plans, lists three cases in which Anthropic will use chats and coding sessions, including to improve its models:

1. The user chooses to allow their chats and coding sessions to be used to improve Claude.
2. The conversations are flagged for safety review.
3. The user explicitly opts in to training in another way, for example by joining the Trusted Tester Program.

Commercial products such as Claude for Work and the Anthropic API are addressed separately.